Tool use is one place where turning off thinking on the Claude Messages API costs quality. On models that allow it, such as Claude Haiku 5.5 with `thinking.type` `"disabled"` (at `high` effort or lower), Claude goes straight to its answer or first tool call. Without that reasoning step it can skip a tool call that the task needs, or write a tool call out as plain text instead of making it. The Turn off thinking troubleshooting guide has the fixes.